**Failures and warnings in Server Card hosting checks**

Failures and warnings mean different things in the MCP Inspector's **Server Card Hosting Checks** report (web client, 2.21.0 and later), which grades how a remote MCP server's JSON card is served. A failure is a missed requirement, such as a schema error or a missing CORS header. A warning is a missed recommendation, such as a wrong media type, plain HTTP or a different `Cache-Control`. Grading follows the ext-server-card discovery guidance, and the `sep-2127-server-card` conformance scenario wherever that guidance leaves a choice.